**The Linked status and what it doesn't show**

**Linked** is the status that a Linked billing customer keeps even when your operator service account's requests for them are being refused. With operator-only authentication turned off, a request from the service account alone that sets `bill_to: "user_profile"` for that customer gets `403 user_profile_not_billable`, and the status doesn't change. Watch your logs for the error, because the status gives no sign of it. Linked billing is part of Claude Platform OAuth, a Beta Service.